`iter.Err()` reports errors from the iterator returned by `client.Messages.Batches.ListAutoPaging`, the Claude Go SDK method for listing Message Batches (asynchronous groups of Messages API requests). `ListAutoPaging` has a single return value, the iterator, with no `err` beside it. The check therefore belongs after the `iter.Next()` loop has finished.

```go
iter := client.Messages.Batches.ListAutoPaging(ctx, anthropic.MessageBatchListParams{Limit: anthropic.Int(20)})
for iter.Next() {
    fmt.Println(iter.Current().ID)
}
if err := iter.Err(); err != nil {
    log.Fatal(err)
}
```